Only Priya and her two co-founders should be able to message the Claude Code session that works on their storefront. At the moment, her bridge forwards whatever arrives.

The bridge is a Claude Code channel, an MCP server that pushes chat messages or other events into a session. This feature is in research preview, and Team and Enterprise organizations must explicitly enable it. The fix is a sender allowlist, checked before `mcp.notification()`, the call that pushes an event to Claude. In TypeScript:

```ts
const allowed = new Set(loadAllowlist())  // from your access.json or equivalent

// inside your message handler, before emitting:
if (!allowed.has(message.from.id)) {  // sender, not room
  return  // drop silently
}
await mcp.notification({ ... })
```

She lists the three sender IDs in `access.json` or an equivalent store. A message from anyone else hits the early `return` and is silently dropped, so it never reaches the session.